Dana runs a small tutoring app built on the Claude API. Every request leaves her backend the same way, and she wants each one tied to the student it was made for. Her current workaround is a spreadsheet of who asked what.

The Claude API has a beta endpoint for this, Create User Profile. Calling `POST /v1/user_profiles` registers one of a platform's end customers and returns an ID for that customer. The response is a `BetaUserProfile` object: its `type` is always `user_profile`, and its `id` is a unique string that starts with `uprof_`.

Dana registers a student, stores the returned `uprof_` ID next to the student's account, and then sends that ID on the requests she makes to Claude for that student.